**Q: If I drop our whole quality manual into Claude for Manufacturing onboarding, it reads every uploaded file cover to cover, right?**

It does not. The plugin's `onboarding` skill follows a rule it calls "classify first, deep-read second". The first pass reads only a header row or a first page, enough to decide what each file is and which setup step it routes to. Only a file that routes to a step is read in full, and only for what that step needs; the skill's example is that a quality manual is not read cover to cover to find a certificate date. A file that cannot be identified goes to the gaps list, where it is named and asked about in one line.